The `browser_toolset_20260801` toolset, Claude's browser use tool for working with webpages in an application-run browser, is supported by these models:

- Fable: `claude-fable-5-2`, `claude-fable-5-1`, `claude-fable-5`
- Mythos: `claude-mythos-5-2`, `claude-mythos-5-1`, `claude-mythos-5`
- Opus: `claude-opus-5-6`, `claude-opus-5-5`, `claude-opus-5`, `claude-opus-4-8`
- Sonnet: `claude-sonnet-5-6`, `claude-sonnet-5-5`, `claude-sonnet-5`
- Haiku: `claude-haiku-5-5`

Set one of these identifiers as `model` in the Messages API request that declares the toolset.